A user who activates the public company area in Anthropic's corporate-legal plugin is told at the end of setup that dedicated skills for that area will arrive in a later release. The matching section of the practice profile, the plugin's config file, stands ready to be populated once those skills ship. This status for the Public Company skills is stated in the plugin's cold-start-interview skill.